Before launch, a language-tutoring startup reviews the tools it gives Claude. One is called `do_lookup2`, its inputs are bare strings with no explanation, and its level input accepts any text although the catalog knows just three levels.

Good tool definitions for the Claude API follow three habits that fix this. Names are clear and descriptive, in the style of `get_weather`, `search_database` or `send_email`. Every input property has its own description. A parameter with a fixed set of values uses `enum`.

```json
{
  "name": "search_lessons",
  "description": "Call this when the learner asks for a lesson on a topic",
  "input_schema": {
    "type": "object",
    "properties": {
      "topic": {"type": "string", "description": "Grammar or vocabulary topic"},
      "level": {
        "type": "string",
        "enum": ["beginner", "intermediate", "advanced"],
        "description": "Learner level"
      }
    },
    "required": ["topic"]
  }
}
```